**My connection is flaky. If it drops during a `/goal` in Claude Code, do I have to nudge it back to life by hand every time?**

In an interactive session on Claude Code v2.1.269 or later, it retries on its own. A dropped connection and an overloaded server are both failures that tend to clear without your help, so the goal (your completion condition) stays set and Claude Code tries again automatically. A notice beginning with `Goal still active` tells you how long it will wait before the next attempt.

The retries are capped. After three automatic retries the goal pauses instead. You can send a message at any point to start the next turn right away.